Two engineers on an expense-report processor disagree. One wants to pair Claude models, and the other wants a single model. A four-step measurement on their own workload decides it.

1. Pull a few tasks from production logs, weighted like real traffic, and write outcome checks such as tests pass, ticket closed, or row count correct. Record cost per task beside the score.
2. Baseline the model tiers across effort levels, not only the default, and plot score against spend.
3. If the curve shows a gap that effort can't close, add the multimodel strategy that fits and re-run the suite. An advisor lets a smaller model escalate hard decisions, and an orchestrator lets a frontier model delegate bulk work.
4. Run the winner in shadow on a traffic slice before cutover, then keep the suite running.

The pairing must beat the single model's whole curve, not one point on it.